**Does this Skill need a validation step?**

Four questions help an Agent Skill author decide. Does the task process many items as a batch? Are its changes destructive? Does it involve complex validation rules? Are the stakes high? A yes to any of them describes a case for having Claude write out a structured plan and having a script check that plan before the work is carried out. The technique is to create verifiable intermediate outputs, and the workflow built on it is called plan-validate-execute.